`section` is the only grouping field on the control entries in the Compliance API's Security posture results response (`GET /v1/compliance/organizations/{organization_id}/security_posture`); one example value is `identity_access`. Counting controls by `section` works, but the rows it produces differ from those on the Security posture page. The page groups controls by product and does not build its groups from sections alone, so the page's groups cannot be rebuilt from the response.